Some users in a Claude government organization have to be deactivated or reactivated in the organization's directory and not through the organization admin portal. You can recognize them on the **Users** page: open the **…** menu on the person's card, where **Deactivate** or **Reactivate** is normally selected, and look for the words **Managed by your identity provider**. When that text is there, make the change in the directory.